**Worked example: limiting and reviewing a group's spend on the Claude apps gateway**

Suppose an administrator runs the Claude apps gateway for developers who use Claude Code. The developers belong to groups in the organization's IdP (identity provider), and each person already has a spend limit. The administrator wants one ceiling for a whole group and a view of what was spent.

The ceiling comes first. Claude Code 2.1.316 added pooled group budgets, so the administrator sets `pooled_budget` on the spend limits admin API. The group's members now share one monthly budget, which applies on top of each member's individual limit.

Some weeks later, the administrator reviews the results with the cost report that arrived in 2.1.317:

```
GET /v1/organizations/analytics/cost
```

This admin API endpoint reads past spend over a date range. It offers four views: in total, per developer, per day and per IdP group. The administrator chooses the group view. The report groups by a daily record of each developer's IdP groups, which a gateway keeps when `admin:` is set. How long the record is kept is governed by `admin.identity_retention_days`.

If the organization also collects Claude Code's OTel (OpenTelemetry) data, 2.1.317 supplies additional labels there. Metrics, events and spans now carry `anthropic.plan`, `anthropic.seat_type`, `anthropic.provider` and `anthropic.custom_base_url`.